**Q: In the knowledge-wiki quickstart in anthropics/claude-quickstarts, where do changes to the notebook go? Can I just open the `.ipynb` and edit it?**

Yes. According to the `CLAUDE.md` in `managed-agents/knowledge-wiki`, the notebook `distill_documents_into_knowledge_wiki.ipynb` "is the source of truth and is edited directly." Changes to it are made in that file itself. One condition applies when the edit is meant to be committed to the folder: the notebook's saved outputs record a real run, so they should be left alone, neither regenerated nor hand-edited.